How many times should a monthly bank reconciliation review be checked? Hannah, newly in charge of control testing at a hotel group, has annual, quarterly, monthly and weekly controls on her list and no sense of how many instances of each to examine.

The audit-support skill in Anthropic's finance plugin (knowledge-work-plugins repository) sets SOX sample sizes by how often the control runs and by risk level, low, moderate or high. An annual control has an expected population of 1 and a sample of 1 at every risk level. A quarterly control, population 4, takes 2, 2 or 3. A monthly control, population 12, takes 2, 3 or 4. A weekly control, population 52, takes 5, 8 or 15.

A moderate-risk monthly review therefore calls for 3 of the 12 months. The skill says qualified financial professionals should review all testing workpapers.